After a publishing house moves Claude Desktop from its cloud provider to Claude Enterprise, editors report that their tasks won't start. The administrator recalls that he once limited which providers Claude Code may use.

That limit is the `allowedProviders` list in Claude Code's managed settings, which are kept apart from Claude Desktop's configuration. When the list is set, it has to contain `"anthropic"`. Tasks in Claude Enterprise need that value to start. Code sessions and Claude Code in a terminal need it too, when they don't use the Claude apps gateway.

Adding `"anthropic"` has a side effect: terminal Claude Code then accepts sign-ins from Anthropic accounts outside the organization. Removing the gateway keys `forceLoginMethod` and `forceLoginGatewayUrl` does the same. To limit those sign-ins, he restricts Claude Code login to his organization.